For the fourth quarter in a row, a product manager at a travel booking company has pushed the cleanup of an old codebase to the bottom of the roadmap. Customers are waiting on features, and every week spent on old code is a week taken from them.

Anthropic's Code Modernization Playbook describes this pattern. It says teams know that code modernization is the way forward, but all too often the short-term cost of delaying more pressing projects is too steep to pay. With a never-ending list of features to build and stakeholders to appease, finding time or resources can be nearly impossible. The playbook's answer is agentic code modernization, meaning modernization done with agentic coding tools that place coding models inside development workflows. It presents this approach as the reason a team does not have to choose between modernizing code and shipping its next feature.